**Supervisor recovery of unresponsive sessions**

The supervisor, the process that runs Claude Code background sessions for agent view (research preview), can revive a session that has stopped responding. This situation can arise when the machine goes to sleep while a session is in the middle of a response. Opening the unresponsive session prompts the supervisor to restart its process, after which the session carries on with the interrupted response from the point where it stopped.